**`claude mcp add --transport http`**

`claude mcp add --transport http` is the Claude Code command that adds a remote streamable-HTTP MCP server, according to the `build-mcp-server` skill in Anthropic's `mcp-server-dev` plugin. It takes a name for the server and the server's URL:

```bash
claude mcp add --transport http <name> <url>
```

Two options extend the command. Adding `--scope user` makes the server global, and adding `--header "Authorization: Bearer ..."` supplies authentication.